Hana looks after the workstations in a college 3D lab. She set up each machine so that students can have Claude Desktop work on their Blender scenes, and she now has a calendar reminder to revisit the download page regularly in case a newer version of the Blender-side piece has appeared.

Blender itself gives that signal. Claude's Blender connector depends on an add-on installed inside Blender, obtained by dragging the install link from the Blender MCP Server page into the Blender window twice: once to allow the lab extension repository and once to install. After that, Blender shows a notification in its status bar when updates are available. Hana can watch the status bar on the lab machines, or ask students to tell her when the notice appears.